Fewer round trips for the same work is the benefit Anthropic states for one feature of its computer use tool. An agent that needs to click, type and take a screenshot can have those three steps come back as a single turn. This capability is called batch actions, and it is offered in the toolset version `computer_toolset_20260801`, which Anthropic announced when computer use left beta.